**Q: I shared a labeled spreadsheet with a partner at another company. Since we block that label in Claude, their Claude can't read it either, right?**

That isn't how it works. Sensitivity label blocking (beta, Claude Enterprise plans) follows the account a person connects with. In the Microsoft 365 connector, your blocked Microsoft Purview labels apply to everyone using a work or school account from your connected Microsoft Entra tenant.

People outside your tenant aren't covered. Labels aren't blocked for someone who connects with another tenant's account or with a personal Microsoft account, even for a file you shared with them. Your list does nothing to keep your partner's Claude from that spreadsheet.